DOCX and HTML-only are two of the state site architectures that REFERENCE-DATA.md lists for Medicaid policy text in the fraud-detection skill of Anthropic's healthcare repository. Maine, Arkansas and Missouri publish DOCX rather than PDF; those files are fetched with `curl` and converted with `libreoffice --convert-to txt` or `pandoc`. OH, MD, OR, OK, MT and RI have HTML-only rule chapters and no PDFs at all, so the rendered page text is what gets saved.